**How to Set Up Legal Builder Hub for a Law Firm or Enterprise**

Legal Builder Hub is the plugin in Anthropic's claude-for-legal repository that finds and installs community-written legal skills. For enterprise and firm deployments, its README advises tightening the allowlist, the file that declares which sources community skills may come from.

1. **Open the allowlist.** The per-install copy is at `~/.claude/plugins/config/claude-for-legal/legal-builder-hub/allowlist.yaml`, and the repo's default is `references/allowlist-default.yaml`. Editing either one lets you add entries, remove entries, or change between restrictive and permissive modes.

2. **Review the default registries.** The default allowlist comes pre-configured with lpm-skills, Lawvable's awesome-legal-skills and Lawvable's agent-skills. The repository's maintainers describe these three as community registries they have reviewed. Remove any you don't want.

3. **Set the mode.** In `allowlist.yaml`, set:

```yaml
mode: restrictive
```

4. **Populate the lists.** Fill in the `registries`, `publishers` and `connectors` lists. This step matters because, in restrictive mode, the installer refuses to fetch, analyze or install anything from an unlisted source. The schema is documented in `skills/skill-installer/references/allowlist.md`.

5. **Add registries as needed.** Besides editing the allowlist, you can add a registry through `/legal-builder-hub:registry-browser`.

6. **Read each skill before accepting it.** Community skills are read before install. The plugin shows the person installing the raw SKILL.md, not a summary, before they accept, and nothing is written to disk without a fresh typed `yes`.